Farah has set up the Claude desktop app so that her accounting colleagues log in with Google through the browser. She keeps reaching for the test button in the settings window, hoping for proof that the setup works.

That button won't give it. In Claude Desktop on 3P, **Test connection** can't check in-app Google sign-in for Claude Models on Google Cloud (Anthropic managed), the Claude API operated by Anthropic and billed through Google Cloud. This method, selected as **Interactive sign-in** and requiring Claude Desktop 19.28495.1 or later, is verified by using it:

1. Click **Apply Changes**, then **Save & Restart**.
2. After the restart, click **Sign in with Google Cloud** and complete the sign-in.
3. Send a message.

A reply from Claude confirms the connection. The other three methods (gcloud sign-in, a credentials file and a helper script) do use **Test connection**.